**Does a customer-managed encryption key lock the Claude Tag API down as hard as zero data retention does? I've seen the same error code tied to both.**

The code is shared, but the reach differs. In the beta Claude Tag API, which only Claude Enterprise organizations can use, a `403` with `compliance_configuration_restricted` has two causes.

A restricted compliance configuration, of which zero data retention is one example, makes the API refuse every `POST`, including one that only clears a value. A customer-managed encryption key (CMEK) is narrower for this code: the API can refuse some requests.

CMEK can also produce a `403` with no code on any request for a Bundle's repositories, plugins, credentials, or domain entries, even a read. Whichever cause applies, ask your Anthropic account team what your organization can change.